`pedagogy_posture_default` sets how much the skills do versus the student in a practice-area guide for the legal-clinic plugin (anthropics/claude-for-legal). Three overrides change that posture for individual document types, for example teach for client letters and assist for file memos. The settings the skills read are:

```
pedagogy_posture_default: assist | guide | teach
pedagogy_posture_client_letter: [override]
pedagogy_posture_memo: [override]
pedagogy_posture_draft: [override]
```

If the supervising attorney names a document type the skills don't currently have, the `build-guide` skill tells Claude to record the intended posture in a `pedagogy_posture_other:` block with a note, which future skills can read.